One public number with a source behind it satisfies the finance question, and it can be headcount, funding raised, valuation, or revenue. From the legal team come the majority owner and any ownership record, the country, number, and date of registration, and the company's legal name and addresses. A selfie and government ID are needed only from an applicant who hasn't completed identity verification in the portal. A company using Claude through a vendor gathers these items for Anthropic's Verification Portal when applying from that vendor's link for zero data retention or Enterprise Frontier Safeguards (beta).